# Troubleshooting: The Claude Code Session Survey Behaves Unexpectedly

The session quality survey is the "How is Claude doing this session?" rating prompt in Claude Code. It is sometimes followed by a second question asking whether Anthropic can look at the session transcript.

**The rating prompt never shows.** Look for `CLAUDE_CODE_DISABLE_FEEDBACK_SURVEY=1`, which turns the survey off directly. Three other variables also disable it when set: `DISABLE_TELEMETRY`, `DO_NOT_TRACK`, and `CLAUDE_CODE_DISABLE_NONESSENTIAL_TRAFFIC`.

**The prompt shows too often.** Turning it off is unnecessary. Set `feedbackSurveyRate` in your settings file to a probability between `0` and `1` to control how often it appears.

**The transcript question never shows.** This is expected in three cases: the organization has zero data retention, organization policy disables product feedback, or `CLAUDE_CODE_DISABLE_NONESSENTIAL_TRAFFIC` is set.

**Ratings stopped reaching our OpenTelemetry collector after we blocked nonessential traffic.** Blocking that traffic disabled the survey. Opt it back in with:

```bash
export CLAUDE_CODE_ENABLE_FEEDBACK_SURVEY_FOR_OTEL=1
```

Ratings are then logged to the configured collector only. The transcript question remains off, as does all other feedback traffic bound for Anthropic.

**I chose Yes, but Anthropic didn't receive my transcript.** Check where the session ran. On Amazon Bedrock, Google Cloud's Agent Platform, Microsoft Foundry, and signed-in Claude apps gateway sessions, Yes produces a local archive under `~/.claude/feedback-bundles/` and uploads nothing. The content stays on your machine until you forward that file yourself.